**`agent`, `title` and `budget` on `session.updated` (Managed Agents on Amazon Bedrock, beta)**

These three optional fields of the `session.updated` event, which records a change to a session, are present only when the update touched them. `agent` appears when the update changed the agent's tools or mcp_servers, and it then holds the session's whole effective agent configuration as a snapshot rather than a diff. `title` carries the new title. `budget` carries the new budget when one was set or replaced, and is null when the update removed the budget.